**Why would anyone iterate on a calm subset of cases rather than whichever eval matters most to them?**

Where there is a choice of eval or slice to hill-climb on for a Claude-powered app, the criterion is signal per token, and low run-to-run variance at small rep counts is one component of it. A rep is one repeated run of the eval. If the baseline's per-rep scores swing widely, a real win looks the same as noise, and the loop ends up chasing variance. You have two remedies: raise the number of reps, or switch to a calmer slice. The other components of signal per token are a mechanism that truly drives the score and one that you can inspect.